**Reviewing a teammate's change ticket: "turn off retention on `bedrock-runtime` for ZDR." What should it contain before I approve?**

Look for two commands in this order. The first shows the current mode, which gets recorded so it can be restored:

```bash
aws bedrock get-account-data-retention --region us-east-1
```

The second applies the change:

```bash
aws bedrock put-account-data-retention --mode none --region us-east-1
```

The ticket should cover every AWS region you use on Amazon Bedrock, and only accounts that have zero data retention (ZDR). It should show that `allowed_modes` includes `none` for each model found by the `bedrock-mantle` model check. Reject it if the account or project serves Claude Fable, because `none` can block that model, and contact your Anthropic account team instead. An account or project set up for Enterprise Frontier Safeguards also needs their input first.